**Walk me through pulling the finished spreadsheet out of a Managed Agents session. What order do things happen in?**

For Claude Managed Agents (beta), there are three steps once your outcome (the rubric-graded task) is under way.

1. Wait until the session is idle. A grader verdict alone isn't enough: on `needs_revision` the session keeps running, and on `max_iterations_reached` the agent may run one final revision.
2. Fetch the deliverables through the Files API with `scope_id=session.id`, using the ID of the session that did the work.
3. Make sure the `files.list` request carries the `managed-agents-2026-04-01` header, which it needs for `scope_id`.

The agent writes these files to `/mnt/session/outputs/`, a directory that self-hosted sandboxes don't have.